`Disabled in ~/.claude/settings.json but still loads` is the notice Claude Code shows for a plugin that the user disabled in that file and that another settings source re-enabled. The notice is accompanied by the settings source responsible, for example managed settings with an `enabledPlugins` entry that force-enables the plugin. It appears in two places, `/plugin` and the output of this command:

```
claude plugin list
```